# Annotated reading: five blocks from a math worksheet

The blocks below illustrate part of a student worksheet in `differentiation.json`, the file from which Anthropic's `k12-lesson-differentiation` skill makes a teacher plan and three tier documents.

```json
[
  {"type": "callout", "kind": "student-note", "label": "Hint", "text": "Equal parts have the same length."},
  {"type": "table", "rows": [["partition", "to split into parts"]]},
  {"type": "number_line", "min": 0, "max": 1},
  {"type": "number_line", "min": 0, "max": 1, "ticks": 0},
  {"type": "workspace", "size": "med"}
]
```

**The hint** is a `callout` of kind `student-note`, a reminder students read on their worksheet. The other kinds are `special` (the target standard, typically once), `student-task` (any task students do) and `teacher-note` (an aside the teacher does not say aloud). A sentence support that students write from would be plain text near its task instead.

**The table** has no `headers`, which suits term/definition pairs. Real tabular data would carry `headers`, a numbered sequence would be a `list` with `ordered: true`, and 2–4 parallel items of similar length would be `cards`, a block never used for long or unbalanced items.

**The first number line** omits `ticks` and so defaults to 10 evenly spaced segments. **The second**, with `ticks` set to 0, is a bare line labeled only at `min` and `max`, which students partition themselves. `marks` is optional.

**The workspace** is writing space, sized `small`, `med` or `large`, or left to a grade-banded default.

Each choice follows what the content is rather than its appearance, since the types are an inventory and not a layout. The Word path renders them block by block. For Claude Docs and Design pages, the skill has Claude render each as the page requires and size the writing space itself.